**Q: Chaining agents one after another must add wait time. Is the idea that you accept slower responses to get better accuracy?**

A: Yes, that is the main goal as Anthropic's "Building Effective AI Agents" guide states it: sequential workflows trade latency for higher accuracy by making each AI call an easier, more focused task. The guide recommends them when a task can be cleanly decomposed into fixed subtasks. It attaches two further conditions. The team should understand the availability and performance characteristics of every agent in the pipeline, and failures or delays in one agent's processing should be tolerable for completing the overall task.